QA strictness is a Legal Builder Hub profile setting, in Anthropic's claude-for-legal repository, that governs how aggressively `/skills-qa` flags issues on a candidate skill before install. It has three levels (lenient, middle and strict) and also covers which failure-mode checks are on. A separate section, skill install defaults, sets the install scope, either user or project, and whether `/skills-qa` runs automatically before a skill is installed.